The Model Context Protocol (MCP) design principles have no fixed order of priority. If two of them conflict in the evaluation of a proposal, they are weighed against each other, not ranked. No principle, whether "convergence over choice," "pragmatism over purity" or any other of the eight, automatically wins because of its position in a hierarchy.